Cyera, an AI Security Platform powered by Claude, can be bought through the Claude Marketplace. A customer that already holds an Anthropic commitment can apply that commitment to the Cyera purchase. The listing invites organizations to contact the team in order to find the right path for their situation.